**Include sensitive topics in memory** is a Claude setting that affects whether health information can be remembered. By default, Claude doesn't save health information to memory. If a user turns the setting on, Claude may remember health-related context from their conversations. The setting is relevant to Claude's health features on iOS, which read Apple Health data and are in beta for US users on Pro, Max and Ultra plans.